**Locating the error of a failed run**

The error from a failed run of a paused Claude Managed Agents deployment sits two levels below the attribute that gives the reason for the pause. In the `anthropic_beta_deployment` data source of the Anthropic Terraform provider, that reason is `paused_reason`, its `error` variant wraps a second `error` attribute, and the full path is therefore `paused_reason.error.error`. The other variant, `paused_reason.manual`, has nothing nested beneath it in the documented schema.

```text
paused_reason.error.error
```